**Q: Our system prompt almost never changes, but the later parts of the request do. I assumed a Claude API request gets one cache marker and any change throws everything away. True?**

No. Explicit cache breakpoints let you place up to four markers yourself, and each one marks the end of a prefix that can be cached. A prefix is the repeating part at the start of the prompt, such as tools, system prompt and prior messages.

Using more than one breakpoint lets you match the parts of your prompt that change at different rates. If a later part changes, calls can still read the earlier parts from the cache. You set each one with a `cache_control` marker, as on this system prompt in Python:

```python
system = [{"type": "text", "text": prompt, "cache_control": {"type": "ephemeral"}}]
```